**Schema for a tool that messages the user mid-task?**

*Claude Fable 5 agent, long async runs. Want something to paste.*

Here is the definition of the send-to-user tool, a client-side tool that delivers text to the user verbatim while the turn continues:

```json
{
  "name": "send_to_user",
  "description": "Display a message directly to the user. Use this for progress updates, partial results, or content the user must see exactly as written before the task finishes.",
  "input_schema": {
    "type": "object",
    "properties": {
      "message": {
        "type": "string",
        "description": "The content to display to the user."
      }
    },
    "required": ["message"]
  }
}
```

It takes a single required string, `message`. When a call arrives, show that string in your UI and answer with a simple acknowledgement. Claude Fable 5 seldom uses the tool unless the system prompt tells it to, so add an instruction there as well.